**The signature-request skill: purpose and structure**

Anthropic's GitHub repository anthropics/knowledge-work-plugins contains the Legal Productivity Plugin, a plugin for in-house legal teams that is designed primarily for Cowork, Anthropic's agentic desktop application, and also works in Claude Code. One of its skills, signature-request, handles the point at which a document goes out for electronic signature. It prepares the document and routes it by running a pre-signature checklist, configuring the order in which people sign, and sending the document for execution.

The skill's description names three occasions for using it. The first is when a contract is finalized and ready to sign. The second is when entity names, exhibits and signature blocks need to be verified before sending. The third is when an envelope, meaning the signature request created in an e-signature tool, has to be set up with sequential or parallel signers.

Its usage line is:

```
/signature-request $ARGUMENTS
```

The argument hint, which tells the user what to supply after the command, reads `<document or contract to send>`.

Work proceeds in four steps, in this order:

1. Accept the document.
2. Run the pre-signature checklist.
3. Configure signing.
4. Route for signature.

Verification therefore comes before any signer details are gathered or anything is sent. The skill also carries a notice marked as important: "This command assists with legal workflows but does not provide legal advice. Verify documents are in final form before sending for signature."